A 400 error can appear right after an application swaps its model ID to Claude Opus 5.6 and changes nothing else, even though the previous model accepted the same request. The place to find the remaining changes depends on how the application is built. Messages API code is handled by the Claude Opus 5.6 migration guide, while an agent on Claude Managed Agents has its own separate steps for moving to a new model.